Before a completed Excel model's outputs are trusted, its formulas can be tested six ways: following precedents back to inputs, following dependents forward to outputs, stepping through complex calculations in Formulas → Evaluate Formula, confirming that projections point to assumptions instead of containing hardcoded values, entering simple test values to see whether expected results appear, and confirming identical logic across every projection period. Step 3 of Anthropic's 3-statement-model skill, found in the anthropics/financial-services GitHub repository, gives Claude this list as its formula integrity checks.